**`EIO: the drive did not confirm that it stored the new content`**

This Claude Code runtime error means what its text says: new content was sent to a drive, and the drive gave no confirmation that the content was stored. Two checks come first. Confirm that the drive has free space, and confirm that the drive is working. After both checks pass, make the change again. The message and its fix apply in the Claude Code CLI, the Desktop app and cloud sessions.